**Where in the Anthropic Python SDK are the methods for a Claude Tag Bundle's repos, and what ID goes in?**

They live under `client.beta.organization.claude_tag.bundles.repositories`, part of the Claude Tag API beta for Claude Enterprise organizations. `retrieve` returns the write access list and the read-only list in one request. `update` replaces whichever of `repositories` and `read_only_repositories` you pass and keeps the other. The first argument of both is the Bundle's `capp_` ID.

```python
client = anthropic.Anthropic()
repos = client.beta.organization.claude_tag.bundles.repositories

current = repos.retrieve("capp_011CZkZjLP1cWxj5EtMmdgbq")

result = repos.update(
    "capp_011CZkZjLP1cWxj5EtMmdgbq",
    repositories=["acme-labs/*", "acme/api", "acme/web"],
)
```

Include every entry that should stay, since `update` removes any repository missing from a list you send. Put an Enterprise Admin API key in `ANTHROPIC_API_KEY` before running this.